Getting a file out of a Managed Agents session with the Anthropic Java SDK involves two namespaces. Listing the session's files goes through `client.beta().files()`, and retrieving the contents drops the `beta()` step. For each downloadable entry, stream the body into a local directory (`outDir` below) within try-with-resources, using `client.files().download(entry.id())`.

```java
var page = client.beta().files().list(FileListParams.builder()
    .scopeId(session.id())
    .addBeta("managed-agents-2026-04-01")
    .build());
for (var entry : page.autoPager()) {
    if (!entry.downloadable().orElse(false)) continue;
    try (var download = client.files().download(entry.id())) {
        Files.copy(download.body(), outDir.resolve(entry.id()), StandardCopyOption.REPLACE_EXISTING);
    }
}
```